A graduate student in economics already knows she wants Coinbase market data and her own portfolio available while she works with Claude. What she lacks is the sign-in step, plus some confirmation that the link works once she has signed in.

The `coinbase-mcp` skill in the Coinbase plugin, listed in the Claude marketplace, handles this. It connects the hosted Coinbase MCP through native OAuth, the authorization method named in its description, and then verifies access. After that, it uses the tools exposed by the selected client for market data, portfolios, orders and other supported workflows.

Two conditions matter for her. The tools in play are the ones her selected client exposes. And the plugin as a whole is listed as read-only access to market data, authorized balances and holdings, and order history.